**Seeing trends without opening another file**

Readers of a sales report can spot a trend or compare segments on the page they are already reading, with no need to jump to a separate file. Claude makes this possible in Claude.ai by building charts and graphs from the user's own figures, for example Q4 revenue pulled from HubSpot, and embedding them in the report document.